**The SDK entrypoint for a per-session sandbox**

An SDK entrypoint is a program that takes the place of `ant beta:worker run` in a sandbox image for self-hosted Claude Managed Agents (beta). It constructs `EnvironmentWorker` and calls `handle_item()` in Python, `handleItem()` in TypeScript, or `HandleItem()` in Go. Make the swap in either of two cases: the sandbox has to serve custom tools, or it needs memory sync settings other than the defaults.